**Q: Why did Claude Code deny this? `$name` points to a harmless scratch folder, not the whole drive.**

```powershell
cmd /c rd /s /q "C:\$name"
```

The denial comes from how Claude Code reads variables in `cmd` targets. When Claude runs `rd`, `rmdir`, `del`, or `erase` through `cmd` from the PowerShell tool, a PowerShell variable that comes after literal text is treated as empty. Here `$name` follows `C:\`, so the target is judged to be `C:\` itself. A drive root is a system path, and by default Claude Code denies `cmd` deletions of system paths in every permission mode without asking you. The value you meant `$name` to hold doesn't enter into the decision. This `cmd` check requires Claude Code v2.1.283 or later.